**I've done embedded work for years. Am I right that once the pre-made Makers Station projects from Code w/ Claude 2026 are on the Cardputer, you're meant to keep modifying them with Claude Code and aren't limited to just running them?**

That's correct. The last of the five Makers Station instructions has two parts. You begin by exploring the pre-made projects on the M5Stack Cardputer itself, after they have been flashed onto it. Then you go back to Claude Code, and the instructions name three directions to take: iterate on a project, extend it, or build something new. For a new build, you tell Claude what you want, and Claude writes the code and flashes it to the device.